**How to attribute a Claude API request to an end customer in Python**

Suppose you resell Claude API access and Example Corp has just signed up. A user profile registers that customer once, and its ID then tags each of the customer's requests. The `/v1/user_profiles` endpoints take a Developer API key or a token with the `workspace:developer` scope, not an Admin API key.

```python
profile = client.user_profiles.create(
    name="Example Corp",
    access_type="passthrough",
    external_user_details={"reference_id": "cust-123"},
)
message = client.messages.create(
    model="claude-opus-5-6",
    max_tokens=16000,
    messages=[{"role": "user", "content": "Hello"}],
    user_profile_id=profile.id,
)
```

1. Create the profile with `client.user_profiles.create(...)`. In the TypeScript SDK the same operation is `client.userProfiles.create(...)`.
2. Fill in the arguments. `name` holds the customer company. `access_type="passthrough"` marks a customer that buys API access from you; for a customer that uses your product, omit it and the default `application` applies. `external_user_details` is given a dictionary here, `{"reference_id": "cust-123"}`.
3. Read the new ID from `profile.id` and save it on your customer record. Creation isn't idempotent, so it should run once for each customer.
4. Pass the ID as `user_profile_id` on every `client.messages.create` call made for that customer.

The creation step can't be pointed at Amazon Bedrock, Vertex AI or Microsoft Foundry, since none of them has the `/v1/user_profiles` endpoints. If your messages go through one of those platforms, create the profiles in a Claude API organization. An organization on Claude Platform on AWS is also an option when the messages run on Bedrock or Vertex AI.